When Ahrefs data shows broken backlinks, two possible remedies are restoring the URL and setting up an equivalent redirect. A read-only Agent Skill in the Ahrefs Skills - Automations.app plugin, listed in the Claude marketplace, uses that broken backlink data to propose a small list of such restorations or redirects. The skill is named `ahrefs-broken-link-reclamation`.